**Surely the Anthropic Java SDK picks allow or deny for me when a Claude Managed Agents tool call pauses? I expected a built-in policy function.**

The choice belongs to your code. In the Java streaming pattern, the function that makes it is called `approve(event)`, and you write it. It can put the question to a person, or it can apply a rule you define. For an unattended run, it should deny the call. Its boolean result selects the confirmation you send back for `call`, the paused tool-use event:

```java
client.beta().sessions().events().send(session.id(), EventSendParams.builder()
    .addEvent(BetaManagedAgentsUserToolConfirmationEventParams.builder()
        .toolUseId(call.id())
        .result(approve(event)
            ? BetaManagedAgentsUserToolConfirmationEventParams.Result.ALLOW
            : BetaManagedAgentsUserToolConfirmationEventParams.Result.DENY)
        .build())
    .build());
```

Invoke it for calls whose evaluated permission is `BetaManagedAgentsAgentEvaluatedPermission.ASK`.